**Q: How do I load MCP tools on demand without wrecking my prompt cache?**

Most providers cache the prompt prefix including the `tools` array, so adding or removing definitions mid-conversation invalidates it. A Model Context Protocol (MCP) host using progressive discovery (on-demand loading of tool definitions) has two options for new tools. It can append newly discovered definitions after the cache breakpoint instead of re-sorting the `tools` array. Alternatively, it can route every call through one stable meta-tool, `call_tool({name, args})`, so the array never changes.

Handle disconnection with care too: treat disconnecting a server as a conversation-boundary operation, not something done per turn. Check your provider's caching documentation as well.